# Design note: an activity panel for an agent built on the Claude Agent SDK for TypeScript

**Goal.** Our chat interface should show what the agent is doing between visible replies, using only messages that the TypeScript SDK emits.

**Waiting indicator.** Version 0.2.108 added `'requesting'` to `SDKStatus`. Ahead of each API request in the stream, the SDK sends this message, provided that `includePartialMessages` is enabled:

```ts
{ type: 'system', subtype: 'status', status: 'requesting' }
```

The panel starts its spinner on that message.

**Memory.** Two additions in 0.2.105 exist so that renderers can surface memory operations: the `system/memory_recall` event, and `memory_paths` on `system/init`. The panel reads the paths at initialization and adds a row for each recall.

**Hooks.** Turning on `includeHookEvents`, available from 0.2.89, yields the lifecycle messages `hook_started`, `hook_progress` and `hook_response` for every hook event type. Each one updates a hook row in the panel.

**Session state.** `session_state_changed` events have not been sent by default since 0.2.83, so the session is launched with `CLAUDE_CODE_EMIT_SESSION_STATE_EVENTS=1`.

**Closing line.** Result messages gained `terminal_reason` in 0.2.91. It explains why the query loop ended, with values that include `completed`, `aborted_tools`, `max_turns` and `blocking_limit`. The field is optional and other values exist, so the panel needs a fallback label. That release also put `'auto'` into the public `PermissionMode` type, which the panel's mode badge must be able to display.

**Options.**

```ts
const options = {
  includePartialMessages: true,
  includeHookEvents: true,
  env: { ...process.env, CLAUDE_CODE_EMIT_SESSION_STATE_EVENTS: "1" },
};
```